**Troubleshooting: A Method Is Missing From the `plot_performance` Chart**

*Applies to:* the Python helper `plot_performance` in the Claude Cookbook guide "Retrieval augmented generation" (July 2, 2024), which compares retrieval augmented generation (RAG) methods from saved JSON summaries.

**Expected result.** The helper uses matplotlib and seaborn to draw a grouped bar chart. Every metric forms a group containing one bar per method, each bar is labeled with its value to two decimals, and the y-axis runs from 0 to 1. Methods are ordered by `end_to_end_accuracy`, lowest first.

**Symptoms.** One method has no bars and a warning says that it "is missing some required metrics", or no chart appears and the output reads "No valid results remaining after validation."

**Cause.** Each loaded result passes through this check:

```python
required_metrics = [
    "average_precision",
    "average_recall",
    "average_f1",
    "average_mrr",
    "end_to_end_accuracy",
]
for result in results.copy():
    if not all(metric in result for metric in required_metrics):
        print(f"Warning: {result['name']} is missing some required metrics. Skipping.")
        results.remove(result)
if not results:
    print("No valid results remaining after validation.")
    return
```

One absent or misspelled key removes the whole method. A summary holding only the four retrieval averages fails, because `end_to_end_accuracy` is mandatory too. If the list ends up empty, the function returns before plotting.

**Fix.** Match the format of the guide's baseline summary. It is written with `json.dump` to `evaluation/json_results/evaluation_results_one.json` and contains `"name": "Basic RAG"` together with `average_precision`, `average_recall`, `average_f1`, `average_mrr` and `end_to_end_accuracy`. Save each additional method in that same folder, which is the helper's default `results_folder`, with its own `name` and those five keys.

**Not a fault.** Bar order follows the ascending accuracy sort, so the method with the best end-to-end accuracy is drawn last in each group regardless of its file name.